**Labeling the connections on a network map of self-hosted Claude Managed Agents**

An architecture drawing of self-hosted Claude Managed Agents shows applications, the server (`cma-server`), its database, and workers inside your network, with an inference provider outside it. Three of the connections on that drawing use a credential, and each uses a different one.

*Applications to server.* Your code calls the Managed Agents API on the server that you run. Label this line "server API key," the credential that authenticates requests to your server.

*Workers to server.* A worker is a program that polls the server for work and runs the agent's shell and file tools in a sandbox. Label this line "environment key." Write the environment's name beside it too, because the key authenticates the work queue of one environment and the sessions in that environment.

*Server to inference provider.* The server calls the provider whenever the agent needs the model. Label this line "inference credential." On the drawing, the line starts at the server, and the server is the component that holds the credential. Applications and workers have no need for it, so it doesn't belong on their boxes.

The third line crosses the network boundary, so add a note about its traffic. The Claude API is the inference provider by default. Until you configure a different one, each model call takes the conversation so far out of your network to the Claude API, and that conversation includes tool inputs and tool results.

| Connection | Credential |
| --- | --- |
| Applications to server | Server API key |
| Workers to server | Environment key |
| Server to inference provider | Inference credential |